No option is offered for bypassing the pre-delivery check on an outgoing cease-and-desist letter in Anthropic's claude-for-legal repository. A `--skip-gate` flag is mentioned only hypothetically: none is provided, and with one, the skip would be logged in the draft file. The check is the send-mode gate, which surfaces the approver and automatic escalations, and the ip-legal plugin's `/ip-legal:cease-desist` skill says it runs on every send-mode use.